`limit` on `BetaManagedAgentsBudget` takes a `BetaMonetaryAmount` and returns the value that `.budget(...)` on `SessionCreateParams` accepts. It is how the Anthropic Rust SDK turns a sum of money, given as a string of cents plus a currency such as `BetaCurrency::Usd`, into the budget of a Claude Managed Agents (beta) session.

```rust
use anthropic::types::beta::sessions::BetaManagedAgentsBudget;
use anthropic::types::beta::{BetaCurrency, BetaMonetaryAmount};

let cap = BetaMonetaryAmount::builder().amount("2500").currency(BetaCurrency::Usd).build();
let budget = BetaManagedAgentsBudget::limit(cap); // $25.00
```

The wrapped value must be supplied when the session is created, because no budget can be added afterwards.